**Pending late outputs: when to send and how to combine**

Late outputs belong to an async tool call on the Claude API, a custom tool call whose first result had `"status": "running"`. One that becomes ready while a request is in flight goes in the message after the response to that request. If several have accumulated for one call, they are joined into a single `tool_result` block that takes the `status` of the newest output, with a line break between the texts. The call's first running result is excluded: a late output is not joined to it.